Fatima owns the main repository of an open-source mapping library. Claude now writes code in her GitLab pipelines, and a co-maintainer suggests giving that job wide access and merging its work without a second look to save time.

The security practices for Claude Code in GitLab CI/CD (beta, maintained by GitLab) point the other way. The job's permissions should be limited, and so should its network egress, meaning the outbound connections it can make. Merge requests from Claude should be reviewed just as those from any other contributor are.

The integration fits that habit, since Claude runs in the project's own GitLab runners, under its branch protection and approvals, and commits results back through merge requests. Fatima narrows what the job may do and where it may connect, and she puts Claude's merge requests in the normal review queue.